**Circuit Diagram Maker in the Claude marketplace: it's a single component with no outside connection, right?**

No, on both points. The marketplace listing for the Circuit Diagram Maker plugin shows two items under "What's included." One is Pagespool for Schemdraw, which connects to api.pagespool.com. The other is named circuit-diagram-maker, and it is described as for use when someone wants a circuit diagram, a schematic or a wiring diagram drawn. So the plugin, which lets Claude draw a described circuit as a file to print, has two components, and one of them connects to api.pagespool.com. The listing also says that the drawing is not tested or checked for safety.